**Q: Account-wide inbound block rules in Zoom Phone. Scopes?**

For rules at the account level, the Inbound Blocked List table in the granular OAuth scopes reference of the partner-built Zoom plugin (anthropics/knowledge-work-plugins) gives four scopes:

| Operation on an account's rules | Scope |
|---|---|
| Add | `phone:write:inbound_block_rule` |
| Update | `phone:update:inbound_block_rule` |
| Delete | `phone:delete:inbound_block_rule` |
| List | `phone:read:list_inbound_block_rules` |

These are listed only in `:admin` and `:master` variants, so a full scope reads `phone:write:inbound_block_rule:admin` or `phone:read:list_inbound_block_rules:master`. No unsuffixed form appears for any of them. The list scope is the odd one out in spelling, with a `list_` prefix and the plural `inbound_block_rules`.